**Q: I want to use `updated_at` to spot changes to our Anthropic telemetry destinations. My understanding is that delivery results don't bump it. True?**

True. On items from the Anthropic Terraform provider's `anthropic_beta_telemetry_destinations` data source, `updated_at` is the time of the last change to the destination's configuration or state. Changes to `delivery_health`, which holds the most recent delivery results, leave it alone.

Two cases need care. An update that sets a header value always changes `updated_at`, even when the value is the same as before. For the destination's workspace list, adding or removing a single workspace doesn't change `updated_at`, while an update that changes the list does.